Batch processing is the Claude Platform feature for handling many Messages API requests together in one batch. The requests are processed asynchronously, and they cost half the standard price. It fits work where there are many requests to run and the application can accept asynchronous handling.